The `caller` field appears in a `tool_use` block of a Claude API response and identifies which caller invoked the tool. It matters for programmatic tool calling, where code in the code execution sandbox can call tools in addition to the model calling them directly. Calls that come from code execution always carry the tag `code_execution_20260120`. That holds whichever version the request declared, so a request using `code_execution_20260521` still gets responses tagged with the earlier string.